**What SEP-2577 deprecated in MCP logging**

At least twelve months is how long the Model Context Protocol (MCP) specification keeps its server-to-client log notification after deprecating it. The deprecation took effect as of protocol version 2026-07-28, is identified as SEP-2577, and can be followed in the deprecated features registry. The affected method is `notifications/message`, and the two schema types that carry the deprecation mark are `LoggingMessageNotificationParams` and `LoggingMessageNotification`.